A developer at a veterinary scheduling startup made a workspace months ago for an appointment assistant. While tidying settings, she looks for a way to change where the workspace's stored data lives and finds no control for editing it.

The setting she is looking for on Claude Platform is workspace geo, part of data residency. It governs where data is stored at rest and where endpoint processing, such as image transcoding and code execution, takes place. Its value is fixed when the workspace is created and can't be changed afterward. A fresh workspace would not give her a different location either, because `"us"` is currently the only available workspace geo. Where the model itself runs is a separate, independent setting called inference geo, controlled through the `inference_geo` API parameter or a workspace default.